The Productive connector for Claude, which links Claude to the Productive agency management platform, lists seven tools with "resource" in their names and two with "report".

Resource tools: `create_resource`, `update_resource`, `delete_resource`, `describe_resource`, `load_resource`, `query_resources` and `search_resource`.

Report tools: `describe_report` and `query_report`.

Among the resource tools, only `query_resources` uses the plural form of the word.